**Q: A few heavy users in our Claude Enterprise org keep asking me for more usage. As an admin, what can I do about that?**

Usage credits are the mechanism. Claude Enterprise administrators can buy usage credits and track them, and they can review the requests that members make for more. So when a heavy user wants additional usage, the request is something an administrator reviews, and the administrator can also see how credits are tracking. As your user base expands, it also helps to configure usage guardrails to manage consumption, which is part of revisiting governance when Claude Enterprise usage grows.